Philip Borge, CEO and co-founder of the AI Excel analyst Crunched, described the company's aim in Anthropic's case study. "We're fundamentally changing how power users work in Excel," Borge said. He explained that Crunched does this by automating all grunt work, one pain point at a time, and by tailoring the product to each firm's specific needs.